**What `pause_turn` asks of the caller**

`pause_turn`, when it appears as the stop reason of a Claude API response that uses the code execution tool, means the API paused a long-running turn. The caller passes the response back as-is in a subsequent request, and Claude continues the turn. That request also needs the paused response's container ID in its `container` parameter. If the ID is missing, the continuation runs in a new container and files from earlier in the turn are lost.